Chats that use the HealthEx integration, the connector that links Claude to personal health records, are never used to train Anthropic's models. Claude's memory feature is designed so that Claude does not use sensitive health data in future conversations, while still keeping the user's areas of concern in mind to inform them. The connector is available to Claude Pro, Max, and Ultra users in the United States.